**Q: I listed one allowed directory in my MCP server's config. The protocol blocks it from reading anything else, doesn't it?**

It doesn't. A configuration-level allowlist on a local Model Context Protocol (MCP) server is a cooperative boundary: a well-behaved server honors it, but nothing in the protocol prevents a malicious or compromised server from reading whatever its process can reach. Think of the allowlist as a guardrail for honest servers. Real enforcement comes from isolation, meaning a sandbox or container in which the allowed directory is the only filesystem that exists. Use the two together, so that the mount you chose is all the server can even see.